Watching a Managed Agent's replies arrive in real time can be done from a second terminal, leaving the first free for sending messages. That is the arrangement in Anthropic's "Agents that remember" workshop, which follows the session's SSE stream of events with this line, where `$SES_B` is a session ID:

```bash
ant beta:sessions:events stream --session-id "$SES_B" --max-items -1 --format pretty
```

The subcommand is `beta:sessions:events stream` in the preview `ant` CLI.